Before Claude Cowork can explain from files why a product metric moved, it needs to find the inputs and have somewhere to put the results. Gathering everything in one local folder handles both. An example is `Product / metrics / wk17`, holding a CSV export from Amplitude or Mixpanel, a flat-file changelog such as `changelog-apr.md`, and the optional prior narrative `narrative-wk16.md`. Once Claude is pointed there, the finished narrative and chart images land alongside the inputs. This location is called the working folder.